When the background for a meeting is spread across Gmail, Slack, a shared Google Doc and calendar notes, it can be gathered into a single page with links back to each original. Anthropic's product guide presents this as a use for Claude Cowork, illustrated by a partnerships lead whose quarterly customer review is 90 minutes away. A source that cannot be reached is reported: per the guide, Claude Cowork says so when that happens, with a not-yet-connected Gmail account as the example.